**`specification/beta/` and `specification/stable/` in MCP extension repositories**

`specification/beta/` and `specification/stable/` are the directories that show a Model Context Protocol (MCP) extension's stage under SEP-3392 (Extension Lifecycle, created 2026-09-25). An extension enters either one only through a pull request that a Core Maintainer approves. The approval means an extension cannot show a stage that no SEP has granted. SEP-3392 counts this among its security controls for the extension lifecycle.